The context window in Claude Code holds the conversation history, file contents, command outputs, CLAUDE.md, auto memory, loaded skills, and system instructions. It fills up as work proceeds. Claude Code compacts it automatically, though instructions from early in the conversation can get lost. Running the `/context` command shows what is using space.

```
/context
```